**Someone on my team keeps saying "that page skips the gateway" about the Claude Console. We use Claude Platform on AWS. What does that mean for permissions?**

It describes the route a page's requests take. Some Claude Console pages read and write their data through the AWS gateway, and on that route the IAM actions for Claude Platform on AWS decide what a principal may do. Other pages, or parts of pages, send their requests directly to Anthropic, and no IAM action check is applied to them. **Files** is an example of the first kind and **Usage** of the second. The split can run inside one page: **Workspaces** uses the gateway except for its spend limits. An IAM policy therefore governs only the gateway-backed parts of the Console.